**Get Artifact Activity (Claude API)**

Get Artifact Activity belongs to the analytics group of the Claude API's beta Organization endpoints. It reports artifact-creation activity for a given day. The results are broken out by MIME type, the standard label for a content format, so the day's activity is divided according to the kind of artifact that was created.

```
GET /v1/organizations/analytics/artifacts
```